A language-tutoring startup separates staging from production with two workspaces. Last month someone applied the staging Terraform configuration while holding production credentials, and the team wants the next such run to fail.

On the Claude API, the Anthropic Terraform provider offers the optional `workspace_id` argument for this. Copy the ID from Workspaces in the Claude Console:

```hcl
provider "anthropic" {
  organization_id = "00000000-0000-0000-0000-000000000000"
  workspace_id    = "wrkspc_00000000000000000000000"
}
```

The argument normally works as a check. The credential decides which workspace the provider acts in, and the provider stops with an error when that workspace differs from the pinned one. Editing the ID doesn't redirect a production credential to staging. One exception exists: a personal or service account key scoped to the organization acts in whichever workspace `workspace_id` names.